**I stream responses and use a lenient JSON parser that can repair truncated tool arguments. If a resumable turn stops mid-call, can I patch it up and execute?**

No. With Resumable Messages (a Claude API beta, header `resumption-2026-10-08`), a turn can pause inside a call to one of your client tools, meaning the tools your own code runs. A call cut off that way is incomplete, and both parsing it and running it are off limits, however forgiving your parser is.

Resume the turn instead. Send back the complete blocks, including any finished `tool_use` blocks, with no `tool_result`. Tool execution starts only when a response has `stop_reason` set to `tool_use`. At that point, run the calls from every response of the turn, apart from skipped calls.